# Interruption Is an Event

Claude Managed Agents (beta header `managed-agents-2026-04-01`) offers two ways of acting on a session over raw HTTP. One addresses the session itself as a resource. The other posts an event to it. Interrupting belongs to the second kind.

An event is a JSON object with a `type`, sent inside an `events` array to `/v1/sessions/$SESSION_ID/events`. A `user.message` event adds a `content` field with the text to deliver. The `user.interrupt` event is smaller, since `type` is its only field:

```bash
HEADERS=(
  -H "Content-Type: application/json"
  -H "x-api-key: $ANTHROPIC_API_KEY"
  -H "anthropic-version: 2026-10-21"
  -H "anthropic-beta: managed-agents-2026-04-01"
)

curl -X POST https://api.anthropic.com/v1/sessions/$SESSION_ID/events \
  "${HEADERS[@]}" \
  -d '{"events": [{"type": "user.interrupt"}]}'
```

The remaining management calls send no body, and the method and path determine what they do:

```bash
# All sessions
curl https://api.anthropic.com/v1/sessions "${HEADERS[@]}"

# One session's details
curl https://api.anthropic.com/v1/sessions/$SESSION_ID "${HEADERS[@]}"

# Delete one session
curl -X DELETE https://api.anthropic.com/v1/sessions/$SESSION_ID "${HEADERS[@]}"
```

Interrupting and deleting are therefore distinct requests: the first is a `POST` to the events path of a running session, and the second is a `DELETE` on the session's own path.

All four calls expand the same `HEADERS` array, as do the calls that create or list agents and the call that creates a session. File operations follow another pattern. Uploading, listing and downloading through `/v1/files` write each header out individually, and `Content-Type: application/json` is absent from all three.